A university user who wonders who is responsible for their Claude for Education account, and for the data tied to it, should look to their own institution. Management of both the account and everything associated with it belongs to the person whom the university organization has designated for the job, and the name of that role is Primary Owner.